An LLM student finds the questioning too gentle for her taste, and her new professor expects outlines to include policy discussion. She wants to adjust both.

In the law-student plugin from Anthropic's claude-for-legal repository, these settings sit in two separate groups of the study profile that `/law-student:customize` displays. **Learning style** covers Socratic versus summary, how much pushback the student wants, and whether the plugin rewrites work or only critiques it structurally. Her wish for tougher questioning is a pushback change. **Outline preferences** covers the outline format (IRAC, CREAC or case-briefing style), the level of rule detail, whether to include policy discussion, and saved outline templates. Her professor's expectation belongs there. She runs the command, picks one group, confirms that change, and then asks for the second, since the skill makes one change at a time.